**The `EBWebView` wildcard exclusions in Anthropic Sandbox Runtime**

`EBWebView` under any directory of `%LOCALAPPDATA%` or `%LOCALAPPDATA%\Microsoft` makes up the two wildcard exclusions in the Windows (alpha) profile read grant of Anthropic Sandbox Runtime (srt). Sessions are refused paths above an exclusion, and for these entries "above" means such a directory exists beneath the path now. A tool's own directory there is grantable until one appears in it. The check runs when every session starts, kept write roots included, and not continuously. A path that exists but cannot be listed is refused like one holding a store.